Oskar maintains small container images for a logistics company, and all of them are built on Alpine Linux. He wants Claude Code inside one of those containers, and he had been planning to build a heavier image on another distribution just to get it running.

He does not need to switch distributions. Claude Code 1.0.73, released on August 11, 2025, added Linux support for Alpine and other musl-based distributions, meaning those built on the musl C library. The support came with one condition: it required a separate installation of ripgrep, the file search tool.

For Oskar the steps are to use version 1.0.73 or later, which `claude --version` will confirm, and to install ripgrep in the image himself alongside Claude Code.